**My auto mode test turn died before Claude even ran the command. The runner log has no warnings, so surely the gateway is innocent?**

A clean log doesn't clear it. A proxy or gateway that rejects model requests asking for auto mode's server-side classifier review can fail the turn without leaving any warning in a Claude Code self-hosted runner's log.

So when the turn fails before the test command runs and there's no `auto mode server check` line for the session, check directly whether your proxy or gateway is rejecting those requests. If it is, have it pass the review request and the results through. The test needs Claude Code v2.1.341 or later on the runner and in the session, and self-hosted environments are a public beta on Team and Enterprise plans.